**Troubleshooting streamed responses from the Claude Messages API**

Message streaming delivers a Messages API response piece by piece, as server-sent events, while it is being generated. The symptoms below each point to a specific feature.

**The stream ended with `stop_reason` set to `"refusal"`.** Streaming classifiers stopped the response for a possible policy violation. This behavior is called a streaming refusal, and client code should check for that value when a stream finishes.

**Tool arguments do not appear as Claude writes them.** Look at fine-grained tool streaming, which passes a tool's input to your client during generation, with no prior buffering or JSON check on the server. If you already use it, check the model and the tool. A strict tool (one whose inputs must follow its JSON Schema) can deliver its input in larger parts, or in one piece, on models later than Claude 5.5.

**The screen shows nothing while Claude thinks.** Thinking titles are brief status lines streamed during thinking that name the current work. Between tool calls, progress updates provide short notes as text, and the reasoning remains hidden. Claude may also be reasoning about each tool result before acting, which is interleaved thinking.

**A long response stopped before it was complete.** Resumable Messages picks up a long response at the point where it stopped, using a resumption token.

**The first token is slow in a long-running agent.** Message threads address this by sending only the new messages on each request. The gain in time to first token is most relevant in long conversations.